To record the questions that test an MCP server along with their expected answers, an author writes XML in which every question sits beside its one verifiable answer:

```xml
<evaluation>
   <qa_pair>
      <question>Your question here</question>
      <answer>Single verifiable answer</answer>
   </qa_pair>
</evaluation>
```

A `<question>` and its `<answer>` are wrapped together in a `<qa_pair>`, and the pairs are enclosed by the `<evaluation>` root. This layout is the output format given in the MCP Server Evaluation Guide, which Anthropic includes in the mcp-builder skill of its anthropics/skills GitHub repository.